An engineering department rolled out Claude Desktop on a third-party platform (3P) for coding only. Its administrator had set `chatTabEnabled` and `coworkTabEnabled` to `false`, yet developers now report that they can start chats and tasks.

The reason is the Unified Claude default, which turns on chats and tasks even if `chatTabEnabled`, `chatAdvancedFileAnalysisEnabled`, or `coworkTabEnabled` is `false`. Since December 17, 2026, this has included configurations that used those keys to leave only Code on.

To keep only Code, the administrator sets `desktopHome` to `off`:

```json
{
  "desktopHome": "off"
}
```

An organization that uses the Enterprise Admin Console doesn't have to make the change by hand: if its settings left only Code on, the console does it. With a bootstrap server, the key must go in the bootstrap response.